`permissions.blockReadsOutsideWorkingDirectories` (Claude Code v2.1.257 or later) restricts what sandboxed commands can read when sandboxing is on, but it makes room for git worktrees. If the working directory of the session is a linked git worktree, sandboxed commands can still read and write the repository's common `.git` directory. A worktree that Claude Code entered partway through the session gets the same treatment as one the session began in, so git continues to function there.